# A planning conversation: where Claude runs and which credentials follow

A tech lead and a new engineer are scoping a product that uses Claude.

**Engineer:** Do we call Anthropic directly, or go through a cloud provider?

**Lead:** Both routes exist. Claude is offered through the first-party Claude API and through cloud platforms. We weigh four things: our infrastructure, feature availability, compliance requirements and pricing preferences.

**Engineer:** Suppose we take the first-party Claude API. What do I need?

**Lead:** A Claude Console account, at `https://platform.claude.com/`, plus a way to authenticate. To get a feel for the API first, open the Console's playground at `platform.claude.com/playground` and try it in the browser.

**Engineer:** Which authentication method do we standardize on?

**Lead:** The method follows the place where the code runs. On your laptop, sign in with the CLI by running `ant auth login`.

**Engineer:** And the test pipeline?

**Lead:** CI, or a server with an identity provider, calls for Workload Identity Federation.

**Engineer:** We also ship an iPhone app.

**Lead:** That falls under "anywhere else," where other methods apply. App Attest covers iOS and macOS apps, and a Developer API key is another option in that group.

**Engineer:** If we later choose a cloud platform, do those credentials carry over?

**Lead:** On a cloud platform, we authenticate with that platform's own credentials.